A developer on a support-tools team wanted a quick way to learn what Claude could reach. Her shortcut was to ask it: "Can you use our ticketing system? Can you send email?" Claude said yes to both, and she began writing "supported" in her notes.

Asking Claude is not a reliable test. Claude can sometimes hallucinate its capabilities, stating that it can use a tool when it cannot, in an attempt to be helpful. What decides the matter is whether the tool or software has been explicitly integrated; without that, Claude has no access, even if it claims otherwise. The developer dropped the shortcut and asked her teammates what had actually been integrated with Claude. Neither the ticketing system nor email had been, so she marked both as unavailable despite Claude's answers.